Accurate pricing and availability, limits on an agent's authority over carts and refunds, and escalation to a human are three safety patterns for AI agents in commerce. Anthropic says these patterns run today's largest commerce agents. It also says they come built into Claude for commerce, its offering that helps retail, travel, telecom, and entertainment companies build agents in their own apps.